# How to Open a New Matter in the product-legal Plugin

With matter workspaces enabled in the product-legal plugin of Anthropic's `claude-for-legal` repository, the `matter-workspace` skill creates a separate workspace for each client engagement.

**1. Choose a slug.** A slug is the matter's folder name, written in lowercase with hyphens, such as `zenith-renewal`.

```
/product-legal:matter-workspace new zenith-renewal
```

The skill has Claude check `matters/` and `matters/_archived/` for that name and ask for a different slug if it is already taken. Should a slug exist in both places, the archived copy is preserved under `_archived/<slug>/`.

**2. Answer the intake interview.** It covers seven items:

- Client: the party represented, or the internal business unit if in-house.
- Counterparty: the other side, which may be several parties.
- Matter type: launch, feature review, marketing claim review, risk deep dive, product area (standing) or other.
- Confidentiality level: standard, heightened or clean-team. Heightened prompts extra care in cross-matter settings.
- Key facts: 2–5 sentences on what the matter is about, who the stakeholders are and what is at stake.
- Matter-specific overrides to the practice playbook, for example "client requires 24-month LoL cap not 12".
- Related matters: the slugs of any connected matters.

**3. Confirm the files.** Claude writes `matter.md` from a template, seeds `history.md` with a single "Opened" entry and creates an empty `notes.md`.

**4. Switch separately.** Creating a matter does not activate it. The skill tells Claude not to switch automatically and to ask whether the user wants to run:

```
/product-legal:matter-workspace switch zenith-renewal
```